**Do Compliance API directory and content endpoints cover the same organizations?**

*Our Claude Enterprise tenant links both claude.ai and Claude Console organizations. With a key covering the parent, I expect every endpoint to treat them alike. Correct?*

Not quite, since the two endpoint groups are defined differently. For a key that covers the parent organization (the tenant's top-level container), the directory endpoints for organizations, users, roles, and groups return data from every linked organization, whether claude.ai or Claude Console. The content endpoints, meaning chats, files, projects, project attachments, and sessions, serve Claude Enterprise data only. Within that group, the chat, file, and project endpoints return claude.ai chats, files, and projects.